Mei leads an engineering department and cares about two Claude projects, and only about what one access group did in them. Her script downloads everything and discards most rows.

Get Project Usage, the beta Claude API endpoint `GET /v1/organizations/analytics/projects` (Claude Enterprise plan, `read:analytics` key scope, new projects experience), can narrow the results itself. Its `filter[]` parameter takes entries in the form `dimension:value`, and the supported dimensions are `project_id`, `rbac_group_id` and `user_id`. Repeating a dimension means OR, and combining different dimensions means AND.

```bash
curl -G https://api.anthropic.com/v1/organizations/analytics/projects \
    -d 'date=2026-03-10' \
    -d "filter[]=project_id:$PROJECT_A" \
    -d "filter[]=project_id:$PROJECT_B" \
    -d "filter[]=rbac_group_id:$GROUP_ID" \
    -H 'anthropic-version: 2026-10-21' \
    -H "Authorization: Bearer $ANTHROPIC_API_KEY"
```

This asks for project A or project B, and that RBAC group. A request allows at most 100 entries, and an unsupported dimension returns 400.